**Sorting credentials by owner before a sandbox run**

For code in a Claude Managed Agents (beta) cloud sandbox with `limited` networking, the outcome of a Claude API call depends on what the call does and on which Claude organization owns the credential. The table classifies common owners relative to the organization that runs the session.

| Credential comes from | How the restrictions classify it |
| --- | --- |
| The workspace where the session runs | The session's organization |
| Any other workspace of that organization | The session's organization |
| A second organization that your company owns | Another organization |
| An outside organization | Another organization |
| A trusted organization (API key or access token) | Not counted as another organization, except when the call triggers a Claude Code routine |

The classification decides the result for some calls. Reading a session is an example: it is not affected when the key belongs to the session's organization, and it fails when another organization owns the key. Other calls fail with a key from any organization, so the table cannot predict success on its own.

Include more than API keys in the inventory. Claude API access tokens and other Claude credentials can fail on the restricted calls too, and a restricted call responds with a 400, 403, or 404 error.

The last row may suggest trusting every organization whose key appears in sandbox code. The recommended order puts that second. Move the affected call out of the sandbox first, and only when it can't be moved, check whether you can trust the organization that owns its credential.